Tomás inherited a workspace from a colleague who left behind several old test setups. He wants to tidy up without breaking a report job that is running in one of them right now, and he would like to reuse a name that one of the old setups already has.

A Claude Managed Agents environment, the place where sessions run, supports four lifecycle operations: list, retrieve, archive and delete. Archiving makes the environment read-only while running sessions continue, so it is the safe choice for the one hosting the report job. Deletion is possible only if no sessions reference the environment, which suits setups that nothing points to.

The name matters too. An environment's `name` must be unique per organization and workspace, so Tomás cannot create a second one with a name already used there.